**I'm curious what early users thought of Claude Code's Code Review. I assumed they complained that it missed the real bugs. Was that the feedback?**

According to Anthropic, no. The company reports that teams using Code Review during its research preview said it was catching real issues before a human reviewer had looked at the pull request. Their requests concerned how the reviews were delivered. They wanted them to be quieter, sized to each change, and faster. Anthropic gave this account in its October 15, 2026 announcement that Code Review had become generally available, and it presented that release's changes to speed, quality and flexibility as what it shipped after hearing from those teams.